**Worked example, please: the session's agent allows one set of sites, a subagent allows another. What's actually reachable?**

Only the overlap. When several `allowed_domains` lists apply to one thread of a Claude Managed Agents multiagent session (beta, header `managed-agents-2026-04-01`), `web_search` or `web_fetch` can reach a host only if every list covers it. Take these values on `web_fetch`, first for the session's agent, then for an agent listed in `predefined_agents` of `subagents`:

```json
{"allowed_domains": ["example.com"]}
```

```json
{"allowed_domains": ["docs.example.com", "example.org"]}
```

The listed agent reaches `docs.example.com` and its subdomains, because `example.com` covers its subdomains and both lists therefore include that host. It cannot reach `example.org`, which the session's agent omits, or `api.example.com`, which its own list omits.